**Q: When do I stop hunting for a cheaper Claude setup? And in what order do I turn the effort and model knobs?**

Effort comes first. Sweep the effort levels on your current model against your eval. If `low` passes, drop one model tier, confirm which parameters and effort levels that tier supports, reset effort to that tier's default, and sweep downward again from there. Move one notch at a time and check each notch against the eval. A step that saves money and gives back accuracy gets reverted.

Once there is no cheaper tier to try, model selection has no further savings to offer. Report the lever as exhausted rather than inventing another step.